**Q: We're a government agency on Microsoft 365 GCC, so I assume I pick one of the "US Government" options for Azure cloud when I set up Claude's Microsoft 365 connector?**

No, leave it on **Commercial**. On the Microsoft 365 card of the Claude for Government Config page, the **Azure cloud** field should be **Commercial** for most tenants, and that includes Microsoft 365 GCC, the standard Government Community Cloud. GCC uses the commercial Microsoft Entra service.

Choose **US Government GCC-High** or **US Government DoD** only if your Microsoft tenant is in one of those clouds, which run on Azure Government. If someone else registered the Entra application for the Claude Desktop connector, ask them which Microsoft cloud the tenant is in before you fill in the field.